**Getting signed commits from sessions on your own machines**

Reviewers on Tomás's open-source tooling team check commit signatures on GitHub, and he is wondering how commits made by Claude on the team's own hardware could be signed.

On a Claude Code self-hosted runner, the process that runs cloud sessions inside your network (public beta on Team and Enterprise plans), `--configure-git` handles this. The flag sets up SSH-format signing for commits and tags. Signing goes through a shim that the runner manages, which signs each commit via Anthropic's signing service using the session's own credentials. The signatures are verifiable on GitHub against Anthropic's published SSH signing key.

Tomás should check his image's git version first. Commit signing needs git 2.34 or later, and the runner checks this at startup and exits with an error when git is older.